Why would an agent answer questions normally and then never finish its first shell command? In self-hosted Claude Managed Agents, replies from Claude don't depend on the process that executes tools like `bash`, so a session can look healthy until it reaches a call that needs one. It then waits silently, without an error, until that process runs the call. The process is called a worker, so confirm that one is polling the session's environment. A failed memory store mount is the other reason a session can stall.